Some applications need to learn what a Claude model can do, and what limits apply to it, while the program is running. Copying those details by hand from a specifications table is not the only route, because Claude Platform makes them available to code. The feature for querying the limits and capabilities of a model such as Claude Sonnet 5.6 is the Models API.